**Self-test with answers: adding an AWS KMS key to Claude**

These exercises cover customer-managed encryption keys (CMEK) backed by AWS KMS.

**1. Put these Claude Console actions for Claude Platform in order: click Add, select AWS KMS, click Add key, paste the ARN, enter a display name, click Continue.**
Under **Encryption keys**, click **Add key**. Enter the **Display name**, select **AWS KMS**, and click **Continue**. Paste the key's ARN into **KMS key ARN**, then click **Add**.

**2. An engineer wants to add and attach a key on Claude Platform from a script. What should the script use?**
It should use the Admin API, which can replace the Claude Console for this part of the setup.

**3. Where does a Claude Enterprise admin begin, and which extra control comes before Continue?**
The starting point is **Encryption keys** on the **Data and privacy** page, under **Organization settings** in claude.ai. After clicking **Add key**, entering a **Display name** and selecting **AWS KMS**, the admin ticks a checkbox confirming that they have read the CMEK documentation. **Continue** follows, then the ARN in **KMS key ARN**, then **Add**. Adding the key can't be undone.

**4. Twenty seconds after Add on Claude Enterprise, no result is showing. Has it failed?**
Not necessarily, since the check may need as long as 30 seconds. Success reads **Encryption key configured.** Failure reads **The encryption key couldn't be added.**

**5. Does the new Claude Enterprise key protect data written last month?**
No. Its protection covers data written after the key was added.